Deal desk is one of the ten agent ideas in the Agent SDK workshop (anthropics/agent-sdk-workshop) that run on the existing tool library. The agent reviews contract terms against standard policy and flags deviations. It is mapped to two tool categories, `knowledge` and `support`, and to two sub-agents, `verifier` and `classifier`. Building it requires no additional tool.